**Q: New to Claude Code here. Tasks get ticked off as done while the linter is still complaining. Can I set some kind of "definition of done"?**

The `TaskCompleted` hook event is meant for this. A hook is a handler you define, such as a shell script, that Claude Code runs automatically at a specific point in its lifecycle. `TaskCompleted` runs when a task is being marked as completed, which lets you enforce completion criteria before the task can close.

Passing tests and lint checks are typical criteria. Your handler runs the check, and if it fails, exits with code 2 and writes the problem to stderr. The task is then not marked as completed, and your message is fed back to the model.